**High-volume workload on the Claude API. Flip everything to Claude Opus 5.6 at once?**

No, shift it in stages. On the Claude API, heavy traffic should move to Claude Opus 5.6 gradually. That advice covers Messages API migrations from every starting model, including recent ones such as Claude Opus 5.5 and Claude Sonnet 5.6, so being one version behind doesn't exempt a large workload. Two steps apply here. Before any production traffic switches, test your code against `claude-opus-5-6` in a development environment. Once that is done, move the heavy production load over progressively instead of in a single cutover.